Cleaning up a two-year-old repository, Lena finds a folder of loose Markdown prompts that colleagues still trigger with a slash. She wonders whether they work with the team's new agent and whether to write more in that style.

These are custom command files, which Claude Code and the Claude Agent SDK both recognize. They are flat Markdown files in `.claude/commands/`, and each filename becomes a command name that you send as `/<name>` in a prompt. They are an older artifact form with the same behavior as skills, so the existing ones still run. For new work, skills are the recommended successor: each skill is a `SKILL.md` file in its own directory, such as `.claude/skills/<name>/SKILL.md`.